**Q: I figured Claude with ToolUniverse only does one-off analyses. Can I get something I can run again?**

Yes. With the ToolUniverse extension in the Claude Desktop App, you can ask Claude for a reusable workflow returned as a composed tool with clear inputs and outputs:

```
Build a reusable workflow that runs multiple literature searches in parallel, consolidates results, and produces a reproducible report. Return the workflow as a composed tool with clear inputs and outputs.
```

Multi-tool studies also extend to proteomics. Claude can be asked to design a complete workflow with ToolUniverse's UniProt, PRIDE and KEGG pathway tools, running from protein identification with mass spectrometry data to functional analysis and pathway mapping.